A retail chain runs a shelf-inventory assistant on separate kubeadm clusters in two warehouses. Both report the same token issuer, `https://kubernetes.default.svc.cluster.local`, so the developer plans to paste both clusters' signing keys into a single registration for Claude API access.

In Workload Identity Federation (WIF), that registration is the federation issuer. With an `inline` JWKS, the key set is supplied directly, and Anthropic only compares `issuer_url` with the token's `iss` claim without ever contacting it. A shared URL therefore doesn't distinguish the clusters.

Inline-JWKS issuers should each be scoped to one cluster. For every cluster, fetch its keys with `kubectl get --raw /openid/v1/jwks` and register them as a separate federation issuer:

```json
{
  "name": "warehouse-east",
  "issuer_url": "https://kubernetes.default.svc.cluster.local",
  "jwks": {
    "type": "inline",
    "keys": [{ "kty": "RSA", "kid": "...", "n": "...", "e": "AQAB" }]
  }
}
```

Then bind each federation rule to that issuer only, by setting the rule's `issuer_id` to its `fdis_...` ID.